**A 400 error after removing a finished tool**

A developer whose slow custom tool has completed its job might delete it from `tools` so that Claude stops using it. On the Claude API, that request fails with a 400 error if the tool was ever answered asynchronously in the conversation, with a running result followed by late output. Async tools require the definition for the rest of the conversation, whether or not the call is over. To block further calls, leave the definition in and use mid-conversation tool changes.